`policy_attestations` is an optional body parameter of the Claude API's beta Create User Profile endpoint (`POST /v1/user_profiles`). It is a map keyed by attestation key, for example `efs_edc_20261119`, and each value says how the platform established the attestation. Sending it needs the `platform-efs-attestation-2026-11-05` beta header and is open only to platforms Anthropic has approved for this. A key Anthropic has not published is rejected, and a key sent with `null` records nothing.

```json
{
  "policy_attestations": {
    "efs_edc_20261119": { "type": "list", "eligibility_list_id": "elst_..." }
  }
}
```